**Changing a Claude Code plugin's settings**

A Claude Code plugin can take settings in two places, and each has its own item in the details menu that you open from the **Installed** tab of `/plugin`. For the `user_config` settings of an MCP server bundled with a marketplace plugin, choose **Configure**. For changeable `userConfig` options declared in the plugin's manifest, choose **Configure options**, which brings up their dialog. Each item appears only when its condition is met, and both may be present on the same plugin.